An invoice-extraction service built on the Claude API is being tested with two different models. The developer's results sheet multiplies total tokens by one hard-coded rate and folds in the spend of a second model that grades the answers. The two variants come out suspiciously close in price.

Two mistakes are flattening the gap. First, an eval's cost should never come from a flat assumed rate. Compute it row by row from the recorded tokens and the model that the row actually used, including that model's cache rates. The price of a cache read differs by model, so no single figure covers every row.

Second, the grading model, called an LLM judge, needs its own accounting. Record it separately as `judge_model` and `judge_usage`. Kept apart, the judge's cost neither hides nor dampens the difference between the variants under test.